Claude Sonnet 5.6 (`claude-sonnet-5-6`) supports mid-conversation system messages in the Messages API, with one known hazard for arithmetic. If a user question requests only the result of a calculation, and a `role: "system"` message containing instructions or reference text comes right after it, the model can answer incorrectly. Place that text before the question within the same user message:

```json
{"role": "user", "content": "Shipping is 4.50 per parcel. What do 38 parcels cost? Give only the total."}
```